**How do I tell from the JSON whether Claude actually ran code on a request?**

Read `usage.server_tool_use.code_execution_requests` in the Claude API response. The code execution tool's usage is tracked there, next to the token counts:

```json
{
  "usage": {
    "input_tokens": 105,
    "output_tokens": 239,
    "server_tool_use": {
      "code_execution_requests": 1
    }
  }
}
```

This response reports one code execution request, 105 input tokens and 239 output tokens. The field alone won't tell you the charge. Code execution costs nothing beyond tokens when the request includes `web_search_20260209` (or later) or `web_fetch_20260209` (or later). Otherwise it is billed by execution time, and a request that includes files is billed for that time even if the tool isn't called.